**Parsing flagged message reads without a closed list of types**

A parser that rejects every value outside a fixed list can break when Anthropic introduces a new one. For tools that read a Safety Case's flagged messages through the beta Safety Cases API, the guidance is to let unknown types through, for example a kind of sender that the code has never seen. Three fields in the read result are open to such additions: `actor` (the recorded sender), `read_reason`, and `content_unavailable_reason`.